**Giving a coding agent MCP design knowledge**

Building a Model Context Protocol (MCP) server involves choices about deployment model, tool patterns and auth. A developer who wants an AI coding assistant to work through those choices, asking about the use case before it scaffolds anything, can supply that knowledge as a portable set of instructions. Instruction sets of this kind, which hand a coding assistant domain knowledge for one task, are called agent skills.